# Code Review: Adding an Agent Module with the Anthropic Terraform Provider

A pull request adds Managed Agents resources on the Claude API to a repository that already uses Terraform. The new child module begins like this:

```hcl
terraform {
  required_providers {
    anthropic = {
      source  = "anthropics/anthropic"
      version = "~> 0.3.0"
    }
  }
}
```

**Comment 1: the source is right.** `anthropics/anthropic` is the only official provider. I always verify this line, because a provider runs with the user's credentials and an imitation with a similar name would get them too.

**Comment 2: keep the entry, drop `version`.** Repeating `required_providers` in this module is necessary. If it were absent, `terraform init` would try `hashicorp/anthropic` and stop. The constraint `~> 0.3.0` should move to the root module, though. While moving it, update it to the newest minor version on the Terraform Registry. The provider is in beta and breaking changes are expected, which is the reason for pinning a minor version.

**Comment 3: the agent arguments.** The description says you adapted the agent from a Claude API request body. Please don't copy those bodies, because Terraform shapes can differ. In this provider each entry in an agent's `tools` is keyed by its type:

```hcl
{ agent_toolset_20260401 = {} }
```

Take the arguments from the resource's Terraform Registry page or from `docs/resources/` in the `anthropics/terraform-provider-anthropic` repository. Its `examples/` directory has working configurations.

**Comment 4: scope.** Terraform makes sense here since the repository already uses it. For the separate prototype you mentioned, which has no Terraform, `ant apply` from the Anthropic CLI is the recommended way to manage Managed Agents resources.